**Something odd: our scheduled Claude agent ran again last night, even though we cut off the service account that created it a week ago. Is that a bug?**

It's the expected behavior. On Claude Models on Google Cloud (Anthropic managed), a Claude Managed Agents scheduled deployment has its access checked when it's created. It doesn't re-check its creator's access on each scheduled run, so revoking the service account's Google Cloud access leaves the deployment running on schedule.

To stop it, act on the deployment itself: pause it, update it or archive it. Scheduled deployments are a beta feature on this offering. Running sessions behave the same way and don't stop when their creator loses access, so review any sessions that service account created as well.